Henrik teaches an evening web development course and is preparing a lesson on how to ask an AI model for better-looking interfaces. He wants reading material that goes deeper than a few sample requests.

The README for Anthropic's Frontend Design plugin offers three brief example prompts and then sends readers elsewhere for depth. For detailed guidance on prompting for high-quality frontend design, it points to the Frontend Aesthetics Cookbook. That cookbook is a notebook kept in a different GitHub repository from the plugin: the plugin lives in `claude-plugins-official`, while the notebook lives in anthropics/claude-cookbooks at the path `coding/prompting_for_frontend_aesthetics.ipynb`. Henrik can open it at this address:

```
https://github.com/anthropics/claude-cookbooks/blob/main/coding/prompting_for_frontend_aesthetics.ipynb
```